**Reviewing a PR for the `anthropic` Python SDK 1.x upgrade. It changes `class TracingTransport(httpx.BaseTransport)` to subclass `httpx2.BaseTransport` and stops there. Approve?**

Not until you check what the wrapper delegates to. A wrapper transport has two ties to the HTTP library: the base class it inherits from and the inner transport that does the actual sending. SDK 1.x uses `httpx2`, the maintained fork of `httpx`, and both ties have to move to it.

The PR fixed the first. Look for the line that builds the inner `httpx.HTTPTransport()` and make it `httpx2.HTTPTransport()`. If it stays on old `httpx`, the wrapper looks converted from the outside while handing the SDK `httpx.Response` objects from the wrong package. Request that change, then approve.